A warehouse operations lead wants Claude's help with shift schedules in a Slack channel, but every mention comes back with a refusal about guests. He has been copying his questions into a notes file to deal with later.

Claude Tag (Claude in Slack) is blocked there because the organization restricts it in channels with guest accounts, which is the default. Any one of three fixes works:

1. Remove the guests. Open **Channel details** → **Members** in Slack and filter by "guests". A guest shows a **guest** badge on their Slack profile.
2. Take the conversation to a channel that has no guests.
3. Ask a claude.ai organization owner to change the guest setting for this channel. Whoever set Claude up in the workspace can say who the owners are.

To test the result, he mentions `@Claude` in the channel. A reply means the fix worked.